# Decision guide: a GitHub organization policy is blocking Claude Code

Commands at the Claude Code prompt that start a cloud session, such as `/autofix-pr`, first check Claude's access to the repository on GitHub. When GitHub refuses because of an organization policy, Claude Code stops before creating the session and names the policy. Match the message to the right action.

**Does the message mention an IP allowlist?**

```text
Your GitHub organization has an IP allowlist that is blocking Claude. Add Claude's IP ranges to your GitHub allowlist.
```

Ask an owner of your GitHub organization or enterprise to allow Anthropic's outbound IP addresses.

**Does it mention single sign-on?**

```text
Your GitHub organization requires single sign-on. Disconnect and reconnect GitHub on the Connectors page in Claude on the web, click Authorize next to your organization when GitHub asks, then try again.
```

Order matters here. Sign in to your organization with single sign-on on GitHub first. After that, go to claude.ai/customize/connectors, disconnect and reconnect GitHub, and click **Authorize** next to the organization when GitHub asks.

**Does it mention Microsoft Entra ID?**

```text
Your GitHub organization's identity provider (Microsoft Entra ID) has a Conditional Access policy that is blocking Claude. Ask your GitHub Enterprise or Entra ID admin to allow Claude in that policy.
```

Send the request to your GitHub Enterprise or Microsoft Entra ID administrator, who can allow Claude in that Conditional Access policy.

In all three cases, run the command again once the change is in place.